**Q: Which config settings will srt's MXC backend reject outright, and why?**

The MXC backend of the Anthropic Sandbox Runtime (srt) on Windows refuses three settings with `backend_unsupported`, because MXC cannot express them with the meaning they have elsewhere.

The first is `network.tlsTerminate`, which means credential masking of request headers is unavailable. The second is `network.allowLocalBinding: true`, at the session level or per command, as nothing outside the container can connect in.

The third is `filesystem.disabled` at the session level. MXC is allow-list in both directions, and the nearest request would restrict access where the setting is supposed to lift restrictions. Per command, `filesystem.disabled` keeps the session's policy, as it does on srt-win, the default Windows backend.